A team that wants its version bump and its code fixes to reach production correctly should release them together, and only after testing against the new version. That is the end point of the Claude API upgrade from `2023-06-01` to `2026-10-21`. Before testing comes code work of two kinds: fixes for whichever breaking changes apply, and edits required by the newer SDK or CLI. Before that comes the switch itself. The sequence of switch, update, test makes up the upgrade steps for API version `2026-10-21`.